`--append-system-prompt-file <path>`, when a wrapper script adds it after `"$@"` on a Claude Code self-hosted runner at v2.1.281 or later, replaces the server's appended instructions and never adds to them. Each prompt file flag takes a single value, and Claude Code keeps the last occurrence. This line therefore discards the server's text:

```bash
exec "$CLAUDE_RUNNER_CLAUDE_BIN" "$@" --append-system-prompt-file <path>
```

Extra instructions can go in the runner image's `CLAUDE.md`, which the runner seeds into every session's user-level config. Self-hosted environments are in public beta on Team and Enterprise plans.